"Can the event log tell us when someone removes a recurring Claude job?" a veterinary clinic group's operations lead asked. Her developer planned to watch the log and start a backup of the job's conversations whenever a removal appeared.

The log in question is the Activity Feed of the Compliance API, and it won't supply that signal. For scheduled tasks it has two blind spots. It does not record a user creating, editing, or deleting a task. It also does not record the deletion of the sessions that goes along with a deleted task.

A backup that starts after the removal would be too late anyway, since those sessions cannot be recovered through the Compliance API. The workable design for this Claude Enterprise organization is a timer: list cloud runs of Cowork scheduled tasks through the remote session endpoints and export their transcripts regularly, without waiting for an event.